**Q: Do I have to repeat every setting in each role policy on the Claude apps gateway? And if I add one model to a role's list, is it appended to the org-wide list?**

No on both counts. The `match: {}` catch-all in the `managed` block acts as a base layer, and every other policy inherits any key that it doesn't set. A role entry only needs what differs from the organization default.

When a role policy does set a key, the key's type decides the merge. The allow-lists `availableModels` and `permissions.allow` fully replace the base's list, so a role that lists one model gets only that model. The record-typed keys `env`, `modelOverrides` and `skillOverrides` shallow-merge: a role's `env` block overrides the keys it sets and inherits the others from the base.